**Reference card: where each expiry date lives for a Claude Enterprise MCP tunnel**

Three credentials of the tunnel stack expire: the connect token, the server certificate and the certificate authority (CA). One expired credential is enough to make requests through the tunnel fail, so each one that applies to you needs a reminder. Which ones apply depends on your certificate option: setup token, "Your own CA" or "Your own server certificate".

**On the tunnel's page in claude.ai**

- The connect token's date, under every option.
- The CA's date, with the setup token option or your own CA.

An Owner or Primary Owner reaches the page from **Organization settings > Tunnels**.

**In your install**

- The server certificate's date, with the setup token option or your own CA. The task ahead of this date is to confirm that the automatic renewal runs.

**Set by you**

- The server certificate's date and the CA's date, with "Your own server certificate". You renew the certificate and replace its CA yourself before those dates arrive.

**A shortcut for `kubectl apply`**

No lookup of the option is needed for a `kubectl apply` install, because all of them use "Your own server certificate". For such an install, skip the automatic renewal check. Its reminders come to three: the connect token's date from the tunnel's page, and the server certificate and CA dates that you chose.